**Does the Python SDK have a streaming download for plugin archives?**

*I'm comfortable with the Anthropic Python SDK but haven't touched the Claude Enterprise plugin endpoints. I'd like to write a version's archive straight to a file.*

It does. Open the Plugins API download through `with_streaming_response` in a `with` block, then call `stream_to_file` on the response:

```python
client = anthropic.Anthropic()

plugin_id = "plugin_01Hq3vX8kZcN2mB7pR4tY9wL"
version_id = "pluginver_01Km7tL4pR9xF5sU2zV3jP6q"

with client.organization.plugins.versions.with_streaming_response.download(
    version_id,
    plugin_id=plugin_id,
) as response:
    response.stream_to_file(f"{plugin_id}_{version_id}.zip")
```

The version ID is positional and `plugin_id` is a keyword. Pass an actual version ID, because the download does not accept `latest`. Afterward, confirm that the zip opens, since an incomplete download can still report status `200`. You need an Enterprise Admin API key with the `read:plugins` scope.